**A failure alert that never fires**

Site reliability engineer Ngozi wrote an alert that watches the top-level record of each Claude Code turn for an error status. Developers report failed commands, yet the alert stays silent.

The cause is how Claude Code tracing (beta) sets OpenTelemetry status on spans, the timed records of each step. Only three kinds of span set status `ERROR` when they record a failure: `llm_request`, `tool.execution`, and `hook`. Every other span always ends with status `UNSET`. That includes the root `claude_code.interaction` span that Ngozi was watching, along with `claude_code.tool` and `claude_code.tool.blocked_on_user`.

She moves the alert to `claude_code.llm_request` for failed API requests and to `claude_code.tool.execution` for failed tool runs. Hook failures show on `claude_code.hook`, a span that requires detailed beta tracing.